A school's scheduling assistant hands timetable generation to a solver that needs several minutes. The developer added a `check_solver` tool, and the logs fill with repeated checks that all say "not done yet".

Async tools on the Claude Messages API include a wait tool for this gap. On Claude Opus 4.8 and newer models, Claude calls it when it has nothing left to do or say until a result arrives. Without it, Claude could only check again and again or end its turn with nothing to say.

```json
{ "type": "wait_20261101", "name": "wait" }
```

The application answers the solver call with `status: "running"`, then holds the `wait` call until the timetable is ready. Waiting isn't Claude's only option: when it has a report or an answer for the principal, it can give it and end its turn. The application then sends the solver's result in a new `user` message.